NumbersGame MCP is a listing among the plugins in the Claude marketplace on claude.com. It lets users query and update two accounting systems, QuickBooks Online and Xero, from inside Claude. The listing's one-line summary names four areas that it covers: invoices, bills, reports and reconciliations. The access runs in both directions, since users can read from the books and also change them.